# Worked example: three bundles for three Slack channels in Claude Tag

An admin holding the **Claude Tag Admin** permission has three Slack channels with overlapping needs. She uses bundles, which are named sets of connectors, repositories, domain entries, plugins, and instructions, and she splits them by capability:

| Channel | `data-readonly` | `github-write` | `monitoring` |
| :- | :- | :- | :- |
| `#platform-eng` | yes | yes | yes |
| `#gtm-analytics` | yes | no | no |
| `#incidents` | no | yes | yes |

**Adding Datadog.** She adds the Datadog connector under **What's in it** on the `monitoring` bundle's page. The connector gets a new credential owned by that bundle. Had she already saved a Datadog key on the **Claude's connectors** tab or in another bundle, she couldn't have picked it here.

**Placing the bundles.** None of the three does anything yet, since a bundle applies nowhere until a row is turned on or a place is added. Under **Where it applies** for `monitoring`, she clicks **Add place** for `#platform-eng` and again for `#incidents`, then clicks **Save changes**. The other two bundles follow the table in the same way.

**Writing guidance.** A note on how to query the team's Datadog metrics should follow the connector into both channels, so it goes in the `monitoring` bundle's **Instructions** section. A note on how `#incidents` formats its status updates concerns one place, so it belongs in that channel's instructions.

**Rotating a key.** Months later the Datadog key has to change. Each credential is defined once, so she edits `monitoring` and leaves `data-readonly` and `github-write` untouched.